**Explore usage**

Explore usage is the view that reports how often Claude artifacts on Explore are viewed and reused. Owners find it in Organization settings > Artifacts. It differs from the artifact metrics in Analytics > Claude Chat on Team and Enterprise plans, which cover artifacts created per day, the percentage of users with 1 or more artifact, and the top 10 users by artifacts generated.